An engineering manager already has general-purpose AI coding tools and asks what a purpose-built migration pipeline has delivered on a real project.

Anthropic's case study of Caylent gives figures for Arborgold, a software company that moved 2,500 stored procedures from SQL Server to Amazon Aurora PostgreSQL using Caylent Accelerate, Caylent's Claude-based delivery system. Translated by hand, the work ran to roughly 2,600 hours. With Accelerate it finished in about 220 hours, reported as a 90% cut in engineering hours. Before translating, Accelerate had found that 1,850 of the procedures were dead code, and Claude retired them.

On the manager's comparison, the active procedures were translated 66% faster than with the general-purpose AI tools tried without Accelerate. Arborgold's projected database costs fell 77%, a figure that is a projection rather than a measured bill.